The night before an investor meeting, a startup founder is happy with every slide body but bored by one headline, which reads "Regulatory Landscape." Regenerating the whole slide to fix two words would put finished content at risk.

Claude for PowerPoint works at the level of individual objects, the same way manual editing does, only faster. She clicks the title and tells Claude, "Make this title more specific to the story we're telling." Claude changes the title alone, for example to "Regulation as a Growth Catalyst," and the body content stays the same. The same approach tightens a single paragraph. This precision is most useful when polishing a deck for a specific audience, where the fixes are one headline or one paragraph and the rest of the slide is done.